**CREparser Lease Abstraction: how the abstract is tied to the lease**

A lease abstract is a summary of the terms of a lease, arranged by topic so that a reader can find a term without going through the whole document. CREparser Lease Abstraction is a connector in the Claude marketplace that produces such abstracts, and it is added to Claude from its listing there. The listing's one-line description reads "Lease abstracts with every term linked to its highlighted clause."

The user starts by attaching a lease. The abstract that comes back covers the parties, the premises, rent and escalations, expenses, the deposit, renewal, termination, assignment and holdover. The listing ends that list with "and more", so these topics are not the full set.

Two things connect the summary to the lease itself. The first is the link on each term: an entry about the deposit, for example, points to the highlighted clause that it came from. The second is a check made ahead of display. According to the marketplace listing, CREparser locates every quoted clause in the PDF and checks each figure and date before anything is shown.

The tool names include a validate tool and a show tool for abstracts, `lease_validate_abstract` and `lease_show_abstract`. The same pairing appears twice more among the connector's tools. One pair is `loi_validate` and `loi_show`, where LOI stands for letter of intent, and the other is `consent_validate` and `consent_show`.